**Session creation returns a 400 naming blocked hosts**

In Claude Managed Agents, a 400 at session creation that lists blocked hosts occurs when the agent declares MCP servers and the environment's `limited` networking does not let them through. Two fixes exist, both made in the environment config. One is to list each MCP server's domain in `allowed_hosts`, leaving none out. The other is to permit the MCP servers with a single flag, `allow_mcp_servers`:

```yaml
allow_mcp_servers: true
```